Can six rounds of work on a Claude-powered app be kept after the eval's grader turns out to have been wrong? The re-graded scores decide. Suppose the former leader drops to third, or stays first with an advantage over the starting version no bigger than noise. Either result shows that the rounds optimized for a faulty signal. Only if the leader keeps both its rank and its advantage does tuning continue. Otherwise `/claude-api hillclimb` calls for presenting old and new grades in a table and proposing a restart from baseline.